**Drafting from the agreements a company already uses**

An in-house counsel at a manufacturer has to prepare a new supply agreement and wants it to follow the company's earlier ones. He would also like a written guide to how his team usually handles such deals. The earlier agreements sit in NetDocuments.

According to its Claude marketplace listing, the NetDocuments plugin supports this work. The listing names three things users can do: ask questions, generate playbooks, and draft new documents based on their precedents. Precedents are the earlier documents that serve as models for a new one, and a playbook is the kind of working guide he has in mind.

The listing says all of this happens "with full respect for your organization's permissions and governance policies." That wording is the listing's own claim. He starts by selecting "Add to Claude" at claude.com/marketplace/plugins/netdocuments.